# Design note: a secret-rotation pipeline for Claude Tag

**Context.** Claude Tag Bundles hold credentials that Claude uses to call outside services from Slack. We plan to rotate their secrets from a pipeline through the Claude Tag API, a beta available only to Claude Enterprise organizations.

**Eligibility.** Two limits need checking before we build. First, not every organization may add or update credentials with the API, and one that stores its data outside the US is among those that can't. Second, certain Bundles accept changes only in claude.ai. The Bundle that an on-call setup attaches is an example, so it stays out of the pipeline's scope.

**Key custody.** The pipeline needs an Enterprise Admin API key with the `write:claude_tag` scope. That scope reaches further than the credentials the pipeline creates. Whoever holds such a key can also update or delete credentials that people added outside the API, such as in claude.ai, with read-only credentials as the exception. We will keep the list of holders short.

**Timing.** After an update, Claude Tag picks up the new secret within about a minute, even for tasks that Claude has already started. The pipeline therefore runs in this order:

1. Send the update with the new secret.
2. Wait a few minutes.
3. Revoke the previous secret at the outside service.

**Secret storage.** Our secrets manager remains the place where secrets are kept. API responses never contain a credential's secret, and a deleted credential can't be restored. If one is removed by mistake, adding it back depends on us having the secret ourselves.